# Worked Example: Filtering Models by Capability in Terraform

A team wants the IDs of models that meet three requirements: support for structured outputs, support for the web search tool, and acceptance of adaptive thinking. The `anthropic_models` data source in the Anthropic Terraform provider (public beta, installed from `anthropics/anthropic`) exposes a read-only Boolean for each one under `items.capabilities`.

```hcl
data "anthropic_models" "candidates" {
  model_lifecycle = ["active"]
}

output "matching_model_ids" {
  value = [
    for m in data.anthropic_models.candidates.items : m.id
    if m.capabilities.structured_outputs.supported
    && m.capabilities.server_tools.web_search.supported
    && m.capabilities.thinking.types.adaptive.supported
  ]
}
```

The `model_lifecycle` argument limits the list to `active` models, and `id` is each model's unique identifier.

**First condition.** `structured_outputs.supported` indicates whether the model supports structured outputs.

**Second condition.** `server_tools.web_search.supported` is true when the model supports at least one version of the web search tool. It does not mean that every version is supported, so the output can include a model that supports only some versions of the tool. The sibling attribute `server_tools.code_execution.supported` works the same way for the code execution tool: true means one version or more, and not necessarily all of them.

**Third condition.** `thinking.types.adaptive.supported` reports whether the model accepts thinking with type 'adaptive', the type in which the model itself decides whether to think and how much.

To require code execution as well, the team would add `&& m.capabilities.server_tools.code_execution.supported` to the `if` clause. All of these attributes are read-only, so the configuration can test them but cannot set them.